Citations is an Anthropic API feature, announced June 23, 2025, that addresses a specific need in AI applications: verifying the sources behind AI-generated responses. According to Anthropic, developers had previously relied on complex prompts that instructed Claude to include source information. Anthropic says this approach often led to inconsistent performance and took significant time in prompt engineering and testing.